Once a sales rep has connected Zoom to her team's CRM add-on, the developer, Mei, has to decide what to keep so the rep isn't asked to connect again tomorrow. In the Zoom plugin's Express.js OAuth example (Anthropic's knowledge-work-plugins repository), a successful code exchange returns `access_token`, `refresh_token` and `expires_in`. The example saves both tokens securely in a database under the user's ID. It also converts `expires_in`, a duration in seconds, into an absolute timestamp in milliseconds, which later code can compare against the current time:

```javascript
const { access_token, refresh_token, expires_in } = tokenResponse.data;

// Store tokens securely (database)
await storeTokens(req.user.id, {
  accessToken: access_token,
  refreshToken: refresh_token,
  expiresAt: Date.now() + (expires_in * 1000)
});

res.redirect('/dashboard');
```

The user then lands on `/dashboard`.